A developer at an online bookstore writes a Python report showing which URL paths each service secret covers. Some rows come back with `None`, and his code prints "all paths" for them.

That conclusion isn't supported. The Claude Tag API (beta, Claude Enterprise organizations only) doesn't show which paths a read-only credential matches. For a Bundle credential with `read_only` set to `true`, the `path_prefixes` field is always `null`. The SDKs show this as `None` in Python and Rust, `nil` in Ruby and Go, and `Optional.empty()` in Java.

An empty list is different: it matches every path. His report should therefore treat the two cases separately. For a read-only credential, it can print "paths not shown," and someone checks the actual paths in claude.ai.